**Passing a runtime fact to an agent from Python**

An application that learns where its user is only after a Claude Managed Agents (beta) session exists can still hand that fact over as system-level context. Wrap the sentence in a text item, put the item in an event's `content` list, and send the event to the session by ID. The model must support mid-conversation system messages. The event type is `system.message`, and the Python SDK method is `client.beta.sessions.events.send`.

```python
event = {
    "type": "system.message",
    "content": [
        {"type": "text", "text": "The user's current timezone is America/New_York."},
    ],
}
client.beta.sessions.events.send(session.id, events=[event])
```